Lowering `trigger`, shrinking `keep`, adjusting `clear_at_least`, emptying `exclude_tools` or switching `clear_tool_inputs` still leaves certain tool calls and their results in the prompt. These five options configure `clear_tool_uses_20250919`, the tool result clearing strategy in the Claude API's context editing beta (`context-management-2025-06-27`). A developer estimating how much context the strategy will free should leave such calls out of the estimate. The calls in question are the ones that the application answered with `status: "running"`.